**Configuration review: a third-party Claude Desktop rollout**

An administrator submitted this plan for a third-party (3P) deployment running v1.25927.0 (2026-08-04), with keys delivered by MDM (mobile device management):

```text
deploymentDisplayName             Acme Engineering
deploymentDisplaySubtitle         Platform team
userContentRendererUrl            http://previews.example.com
enduserAttribution                (leave on)
disableBrowserExternalNavigation  true
managedMcpServers                 one server; its provider has no discovery document
```

**Display name and subtitle: approved.** Both keys arrived in v1.24012.0 (2026-07-21) to customize the deployment name and an optional subtitle in the account menu and sidebar. Version v1.25927.0 let them come from MDM and a local configuration file as well as a bootstrap server.

**`userContentRendererUrl`: fix the scheme.** The key, also from v1.24012.0, sets the HTTPS origin that renders artifact and file previews. Use an `https://` origin, or leave the key unset to get the default Anthropic-hosted renderer.

**`enduserAttribution`: rename to `endUserAttribution`.** Version v1.25927.0 corrected the spelling. The old form is still accepted, though it records a configuration warning. The feature, added in v1.24012.0, shows the signed-in user in the sidebar, account menu and Code tab, and sends that identity as OpenTelemetry `enduser.id` to the configured collector. An existing static `enduser.id` is kept, and administrators can turn the feature off.

**`disableBrowserExternalNavigation`: move it.** Version v1.22209.0 (2026-07-16) placed this key in Claude Code's `managed-settings.json`. Set to `true` there, it holds the Code tab's Browser pane to localhost for users and Claude, leaving local dev servers and file previews unaffected.

**Managed MCP server: incomplete.** Add `oauth.authorizationUrl` and `oauth.tokenUrl`, which v1.24012.0 provided for identity providers without a discovery document. Add `oauth.additionalRedirectReferrerHosts` if sign-in callbacks come from a host other than the authorization URL's.